Dmitri's server closes out a purchasing agent's run whenever it is notified that the agent has gone quiet, and buyers complain that questions meant for them never arrive. The cause is that the Claude Managed Agents webhook `session.status_idled` has two meanings: the agent is done, or it is waiting on a tool result. The handler has to list the session's events and look for an `agent.custom_tool_use` event, such as a call to a custom tool named `escalate`, that has no result yet. In Python, with `client` as an `Anthropic()` client:

```python
if event["event_type"] == "session.status_idled":
    events = client.beta.sessions.events.list(session_id=session_id)
    pending = [
        e for e in events.data
        if e.type == "agent.custom_tool_use" and e.name == "escalate"
        and not has_result(events, e.id)
    ]
    if pending:
        for tu in pending:
            enqueue_for_review(session_id, tu.id, tu.input)
    else:
        finalize_run(session_id)
```

`has_result`, `enqueue_for_review` and `finalize_run` are helpers that Dmitri's server supplies. Pending calls go to review, and only a session with none is finalized.